**I've got three things to build on Claude: a prototype, a live support widget that should grow, and a weekly backfill that can take its time. How do Anthropic's tiers map onto these?**

Standard covers the first two. It is the default tier, meant both for piloting and for scaling everyday use cases, so the prototype and the widget fit there.

The backfill suits Batch, which is best for asynchronous workflows that can wait or that benefit from being outside your normal capacity.

The third tier, Priority Tier, is an option only if your organization has an existing capacity commitment. Those commitments are no longer for sale, and service tiers are legacy. Should the widget need guaranteed capacity, contact sales at https://claude.com/contact-sales.